**`/claude-for-msft-365-install:setup`**

`/claude-for-msft-365-install:setup` is an interactive wizard in Anthropic's `claude-for-msft-365-install` plugin, the admin tooling that lets the Claude Office add-in call Vertex AI, Bedrock, or an LLM gateway instead of Anthropic's API. The wizard does three things: it provisions cloud resources, it handles admin consent, and it writes the manifest for the add-in. An admin runs it inside the session after installing the plugin.